After an evening of coding, Hana has a small program that offers weather tools to a language model, and she wants to try it in a real chat without writing a client of her own. An old copy of Claude's desktop app has been sitting on her laptop for months.

Claude for Desktop is an existing host for the Model Context Protocol (MCP), meaning an application that MCP servers connect to, so it works as the place to test her server. Anyone without the app installs the latest version from https://claude.ai/download. Someone in Hana's position, who already has it, should update it to the latest version before testing.

With the current app in place, she lists her server under the `mcpServers` key in `claude_desktop_config.json`, saves the file and restarts Claude for Desktop.